**A teammate says that every `output_format` argument in our Python code needs a beta header for Claude Opus 5.6. True?**

Not for Pydantic models. When you pass a Pydantic model as `output_format` to `parse()` or `stream()`, the Python SDK sends it as `output_config`. Those calls work with Claude Opus 5.6 unchanged and need no beta header.

A schema dictionary behaves differently. In Python SDK v1.0 and later, passing one as `output_format` raises a `TypeError` from the SDK, so move that value to `output_config.format`. Your teammate is likely thinking of a third case: the deprecated `output_format` placed in the request body, which gets a 400 error unless the `structured-outputs-2025-11-13` beta header is added.